Marta maintains a billing service and used to end small requests to Claude Code with "just do it, no need to plan first." She wanted a planning step only for the tangled jobs, such as a migration that could go three different ways.

The feature in question is plan mode, and Claude Code 2.1.345 (December 10, 2026) changed it in two ways. Claude now decides whether to use the Explore and Plan agents, and it suggests plan mode only when the right approach is unclear. For a task with an obvious route, Marta should therefore not expect the suggestion. For her ambiguous migration, Claude may still propose planning first. She can confirm that her installation includes the change by checking for 2.1.345 or later:

```bash
claude --version
```